Voice mode in Claude, the mode in which Claude speaks and listens, has a language setting of its own. That setting determines the language Claude speaks and the language it listens to during voice mode. It is separate from the display language, which is the language of the app's interface and is chosen elsewhere.